**Q: Our collector has gone quiet. Where do I see whether Claude API span deliveries are failing?**

I'd love to know when the last one actually went through before I start digging into our own side.

**A:** Retrieve the telemetry destination, meaning the OpenTelemetry export target that points at your collector, with `GET /v1/organizations/telemetry_destinations/{destination_id}`. The most recent delivery results sit under `delivery_health.traces`, which has the fields `last_error`, `last_error_at`, and `last_success_at`. This excerpt of the example response uses placeholder values:

```json
"delivery_health": {
  "traces": {
    "last_error": "last_error",
    "last_error_at": "2019-12-27T18:11:19.117Z",
    "last_success_at": "2019-12-27T18:11:19.117Z"
  }
}
```

Be sure to read the nested `traces` object inside `delivery_health`. The response also has a top-level `traces` object, which holds different fields.